**Q: Need to validate agent identifiers from the Bedrock list call before I store them. What format are they?**

In a List Agents response for Claude Managed Agents on Amazon Bedrock (`GET /anthropic/v1/agents`, beta), `id` is the agent's unique identifier, and it's a string that matches this pattern:

```
^agent_(local_)?01[1-9A-HJ-NP-Za-km-z]{22}$
```

Reading it left to right: the prefix `agent_`, an optional `local_`, the digits `01`, then exactly 22 letters and digits. That final group excludes `0`, uppercase `I` and `O`, and lowercase `l`. A valid example is `agent_011CZkYpogX7uDKUyvBTophP`. Make sure your validator accepts the `agent_local_` form too, because the pattern allows it.